**Q: After compaction my agent can still see its old tool results somewhere, right? I figured the summary just gets added on top.**

No, the summary replaces the history. SDK-based automatic context compaction, enabled through `compaction_control` in the Anthropic Python SDK (0.74.1 or later), clears the conversation and discards the detailed earlier content. The agent then continues with only the summary.

In the support-ticket workflow from the Claude Cookbook tutorial of November 24, 2025, the discarded material included detailed classifications, knowledge base search results and drafted responses. While working on ticket 5, the agent was no longer carrying the full tool results from tickets 1-4, only brief records of them in the summary. This describes the SDK-based method; server-side compaction is what's recommended for Opus 4.6.